Claude Enterprise is not FedRAMP authorized today, Anthropic states on its page for government customers. FedRAMP is a certification for cloud services. The company is pursuing FedRAMP Moderate authorization for Claude Enterprise through the FedRAMP 20x program, and it is listed as "in process" on the FedRAMP Marketplace. Anthropic says it has no confirmed timeline to share yet.